**Q: I skipped a quarterly payment earlier this year. I assume the Small Business plugin's tax summary just folds what I missed into one number with my next payment?**

A: It doesn't present them as one number. The tax-season-organizer skill in Anthropic's Small Business plugin gives any missed quarter its own catch-up line, separate from the next payment. For the quarterly payment itself, the skill takes total estimated liability, subtracts payments already made, and divides the result by the quarters still ahead. The summary then shows the dollar amount due and the due date. Total liability here means self-employment tax plus federal income tax. The figures are estimates prepared for your accountant to review, and they are not tax advice.